`ContentTooLargeError` is the class that the Claude Python and TypeScript SDKs use for HTTP 413; the C# SDK calls it `AnthropicContentTooLargeException`. A 413 carries the error type `request_too_large` and means that the request exceeded the size limit of its endpoint. On the first-party Claude API, Cloudflare returns it before the request gets to the API servers. In this Python sketch, `send_request` and `handle_too_large` are your own functions:

```python
try:
    send_request()
except anthropic.ContentTooLargeError:
    handle_too_large()
```